**When hand-rolled refusal retries make sense**

*From a backend engineer:* I'd rather not maintain retry code if Claude Platform can move a declined request to another model for me. Under what circumstances do I actually have to own that logic?

*Answer:* There are two. The first is when you need custom logic around the retry. The second is when the model you call has no server-side fallback, meaning the platform won't pass the refused request to another model for you. Claude Haiku 5.5 (`claude-haiku-5-5`) is such a model, so an app built on it handles refusals in its own code. The app watches for `stop_reason: "refusal"` in the response and sends the same request to a second model, such as `claude-sonnet-5-5`, which can usually answer it.